Doppel built a self-healing system for email threat detection, in which Claude helps identify the pattern behind an attack and suggests changes so similar threats are detected later. According to Anthropic's Doppel case study, the company is building the same approach into the rest of its products. It is doing so as it expands its platform to protect both AI agents and people.